A wholesale bakery parses shop orders with the Claude API and has capped what one order may cost. In a quick speed screening, one setup landed a hair over the cap and another far over it, and the developer is tempted to cut both.

A measured latency sweep treats them differently. A configuration (one combination of model, effort and thinking) loses its full pass on cost grounds only when it measures above the cost limit by more than the noise, the gap between two runs of the same setup. That one is marked "above your cost limit".

If the near miss is within the noise, it gets no such mark. Provided it wasn't dropped as a clear loser on quality or speed either, it goes on to the full eval with the other survivors.